**Q: I followed the Claude Cookbook knowledge graph guide and my people list has both "Buzz Aldrin" and "Edwin Aldrin". Did extraction go wrong?**

Nothing broke. "Knowledge graph construction with Claude" extracts from each document in a separate call, so the raw results contain the same real-world entity under different surface forms, meaning different written names. The guide's own sample run, with `claude-haiku-5-5` on six Apollo-related Wikipedia summaries, lists both "Buzz Aldrin" and "Edwin Aldrin" under PERSON. This is the entity resolution problem, and the next stage of the guide solves it: `claude-sonnet-5-5` clusters the names of each entity type, using the one-sentence descriptions from extraction as context, so that variants collapse into one canonical node.